A regional arts council employs more people than it has Claude seats, and its deputy director is wondering whether to delay the rollout or to apply the new AI rules only to those who get access.

Neither is needed. An organization on a Claude Team or Enterprise plan with fewer seats than staff should invite in waves. The first wave goes to the teams whose answers to the staff check-in, the short set of questions sent while drafting the policy, showed the most AI use. Everyone else is told when their turn comes. The AI use policy is not phased: it applies organization-wide from day one, including to people still waiting for an invitation. For a structured pilot, the launch section of the Claude Enterprise Administrator Guide covers champions and phased rollout.